Text that has already arrived from a Claude API stream is not guaranteed to be the whole answer. If the stream is cut off, a story being printed by a Python program may lack its ending. Two streaming practices apply here: handling partial responses, so incomplete content is accounted for, and using timeouts that are appropriate to the application's own needs.